**What's behind a 409 when removing a member?**

*Hi all! Our little admin tool usually removes people from the organization without trouble, but today one request to the Claude API ended in a 409. I hadn't planned for that status at all. Is it something this call is known to return?*

Yes, 409 is one of the statuses defined for that call. The beta Remove User endpoint (`DELETE /v1/organizations/users/{user_id}`) can fail with the error code `concurrent_membership_change`, and that code is delivered with HTTP status 409. You can confirm it in the response body, where the code appears as the value of `error.details.error_code`. Add a case for `concurrent_membership_change` to your tool next to your handling for the general HTTP errors, which any method can return.